A paralegal at a nonprofit inherited a handbook in which every state page reprints the entire rule with one line changed, and she wants a leaner layout. The `policy-drafting` skill in the employment-legal plugin of Anthropic's claude-for-legal repository takes that approach. For each jurisdiction where the rule differs from the core policy, Claude writes a supplement in this shape:

```markdown
### [State] Supplement

Employees working in [State] are subject to the following in addition to / instead of the core policy:

- [Specific difference]
- [Cite the state law if helpful]
```

The supplement says whether its terms add to or replace the core, lists the specific differences, and cites the state law when that helps. The skill tells Claude to keep supplements tight, including only what is different and not repeating the core policy.